A museum's web developer, Chloe, has been asked to let curators search catalog files on their own computers from Claude Desktop. She has written nothing yet and wants the whole path from an empty folder to something she can hand over.

The thing to build is an MCP Bundle (MCPB), a `.mcpb` file that installs a local MCP server in one click. She starts by installing the MCPB CLI:

```bash
npm install -g @anthropic-ai/mcpb
```

Next she writes a stdio MCP server with the MCP SDK (`@modelcontextprotocol/sdk`). Then she generates the manifest and packs the bundle:

```bash
mcpb init
mcpb pack
```

Chloe double-clicks the generated `.mcpb` file to install and test it in Claude Desktop. Before distributing it to the curators, she should review the testing and best-practices guidance in the README of the MCPB repository.